**For a coding project that takes many sessions, can I just let Claude jot down memory notes as it goes?**

A deliberate setup is the better fit. When a software project spans multiple agent sessions, plan the memory files up front instead of having them written ad hoc while work progresses.

Claude's memory tool stores files under `/memories` that persist between sessions. Set up on purpose, those files become a recovery mechanism: every new session picks up from the state that the previous session recorded.

This approach is the multisession software development pattern. A first session creates the files, later sessions begin by reading them, and each session updates the progress log before it ends.